**`anthropic-version` and `x-api-key` on Download Code Artifact Version Content**

`anthropic-version` and `x-api-key` are the two request headers listed for Download Code Artifact Version Content, the Compliance API endpoint at `GET /v1/compliance/apps/code/artifacts/{artifact_id}/versions/{version_id}`. Both take string values. They differ in one respect: `x-api-key` is marked optional, while `anthropic-version` is not marked optional. A curl request can set the version header like this:

```bash
-H 'anthropic-version: 2026-10-21'
```